An agency's designers have joined a startup's project channel in Slack, and the product manager asks Oyelaran, the organization Owner, to "just make Claude's access to our systems work in there." The access in question also covers services the designers have never touched.

In Claude Tag, that access is a federated connection, set up through **Federated agent access**, and it sits in a bundle. When such a connection fails in a channel with guests or a Slack Connect channel (one shared with another company), the decision turns on the whole bundle. Oyelaran attaches it in the way such channels require only if the guests or the other company's people should be able to have Claude use everything in it. The team then asks again in a new thread.

If the designers shouldn't have that reach, or Claude can't use federated connections in that channel, employees ask from a channel that has no guests and isn't shared.